Every lever considered while speeding up a Claude API workload through a measured, eval-based search ends in one of four states. It was kept, it was dropped, the outcome is "can't tell", or it was "not tried". No fifth label exists. These verdicts go in the Status column of the options table, the search's row-per-lever summary, where a lever means one candidate change for reducing latency.